Claude's Holiday 2026 usage promotion, the 2x usage offer from December 21, 2026 to January 3, 2027, does not reach every plan. Left out are Free plans, usage-based Enterprise plans, HIPAA-enabled Enterprise organizations, and Enterprise plans for government agencies, public schools and public universities. Anthropic may also leave out accounts that were flagged for possible abuse. A user who believes that Anthropic got this wrong can contact Support.